Variance commentary falls due on the same day every close, so Claude Cowork can run a skill against the latest actuals automatically instead of waiting for a manual request. There are two ways to set this up: the Scheduled entry in the Cowork sidebar, or the `/schedule` command typed into the prompt, as in this example using the Finance plugin's `/variance-analysis` skill:

```
/schedule Every Monday at 9am, if a new actuals file is in FY26-Close, run /variance-analysis against it and write the draft to that folder.
```